**Planning a jump from Opus 4.7 straight to Opus 5.6. Will our hard-coded input and output ceilings need new numbers?**

The published ceilings stay the same. Every current Claude Opus version has a 1M-token context window and a 128K-token max output. That holds along the whole line: `claude-opus-4-6`, `claude-opus-4-7`, `claude-opus-4-8`, `claude-opus-5`, `claude-opus-5-5` and `claude-opus-5-6`. Whichever two of these you move between, neither limit changes.

This answer covers only those two limits. To compare feature support before switching, retrieve both models from the Models API with the Python SDK and check `.supported` on the capabilities you rely on:

```python
m = client.models.retrieve("claude-opus-5-6")
if caps := m.capabilities:
    caps.structured_outputs.supported
```